**Telling the customer from the agent in a Zoom co-browsing session**

A co-browsing session built on the Zoom Cobrowse SDK has two kinds of participant, and a value called `role_type` distinguishes them. A value of 1 marks the customer, while a value of 2 marks the agent. This split is named the "two roles pattern" in the `zoom-cobrowse-sdk` skill, a reference skill shipped with the partner-built Zoom plugin in the anthropics/knowledge-work-plugins repository on GitHub.